Integration in scvi-tools can go wrong in either direction. If it has been too aggressive and over-corrects the data, switch to scANVI and supply labels. If batches fail to mix, they probably share too few features, so raise the count of highly variable genes and check how much the batches' genes overlap. These pairings of symptom, likely cause and quick fix come from the Quick Diagnosis table in the scvi-tools skill's troubleshooting guide, which is part of Anthropic's bio-research plugin.